**Q: How does Claude Code decide what to do with a `Remove-Item` that fits more than one rule?**

The first case that matches wins. With the PowerShell tool enabled, Claude Code examines the target of `Remove-Item` and goes through three cases in this order:

1. System paths: the filesystem root, drive roots, the top-level directories of either, and your home directory. These are denied in every permission mode.
2. Wildcards: a bare `*` or a target ending in `/*` or `\*`. These are also denied in every mode.
3. Your working directory or one of its parents, with `-Recurse`. This needs approval according to your permission mode, and `bypassPermissions` skips the check.

If you work in a folder under your home directory and Claude tries to remove the home directory with `-Recurse`, the system-path case matches first, so the command is denied.